**Our serializer skips thinking blocks whose text is empty. One of them sat between two normal ones, and Claude Opus 5.6 returned a 400. Why would an empty block matter?**

Skipping it broke the chain. The prefix check on models with preserved thinking doesn't compare thinking blocks as content, but the blocks you send must form an unbroken run: each one, apart from the first, needs the same previous thinking block it had when Claude produced it. Removing a middle block gives the next one a different predecessor, so the check fails. Leaving out the oldest blocks, the newest blocks, or all of them is allowed. Fix the serializer to send assistant turns back exactly as returned, empty-text thinking blocks included.